The EFS eligibility list, which Anthropic provides so that a platform can check customers for Enterprise Frontier Safeguards (EFS), becomes accessible under two conditions: the platform is approved, and it has accepted the EFS terms. The list comes in versions. The platform downloads a given version a single time and stores that version's ID. The requests for doing so are the same ones used for zero data retention (ZDR).